Someone who wants a report every Friday or a briefing every morning doesn't need to ask Claude again each time. In Claude Cowork, the work is described once and Claude repeats it at the chosen cadence, and it can run in the cloud so that it continues while the computer is turned off. The same work can also be started on demand whenever it's needed. This feature is called scheduled tasks.